Legacy ZDR is the one arrangement under which Claude Managed Agents (beta) qualifies for Zero Data Retention, and then only for self-hosted Managed Agents. In every other case the feature is not eligible for ZDR. Sessions are stateful resources, so their transcripts are kept until you delete them yourself.